# How to create a design Skill in Claude

A Skill is a package of instructions and reference files that Claude applies when a task calls for it. These steps create one that raises the quality of visual work.

**1. Turn on the required capability.** Open Settings > Capabilities > Skills and make sure that code execution and file creation is turned on. Claude needs it both to create Skills and to use them.

**2. Describe the Skill in a conversation.** Tell Claude what the Skill should do, and cover three things:

- When it should activate, such as on requests for presentations, spreadsheets, HTML artifacts, PDFs or anything visual.
- Which frameworks, standards and processes Claude should follow when designing.
- Which reference files it should contain, such as a checklist of design questions or a catalog of techniques.

**3. Review what Claude builds.** Claude returns a complete skill structure. The main instruction file, `SKILL.md`, defines when and how the Skill activates, and supporting reference files hold the material that Claude consults. In the Claude Academy example, the main file is `design-elevation/SKILL.md`.

**4. Install it.** Add the entire `design-elevation` folder, including the reference files, to your skills directory. The Skill is usable immediately once it is in your Claude Skills library.

**5. Ask for visual work as usual.** On the next request for visual output, such as "create a sales dashboard" or "make a presentation deck", Claude consults the Skill's files automatically. There is no need to restate design requirements each time. Referring to "design excellence" in a chat also leads Claude to apply the Skill's visual thinking to whatever you are creating.